**Q: I want to try the policy-redraft skill in Anthropic's claude-for-legal repo. How do I give it the regulation itself?**

A: The `/regulatory-legal:policy-redraft` skill, which drafts a proposed marked-up fix for a gap between a regulation and one of your policies, takes the rule text in any of three forms. One is output from `policy-diff`, the plugin's per-requirement gap analysis, where the rule has already been extracted and tagged. Another is a fetched regulation, whose origin gets noted with a provenance tag. The third is rule text you paste yourself, which is tagged `[user provided]`. Rule text is one of three required inputs, alongside the gap and the current policy text, and the skill tells Claude to ask for anything missing rather than infer it.